**Applying the auto mode changes without a restart**

Fleets that boot a Claude Code self-hosted runner per queued session can't follow the "restart the runner" steps of the auto mode update, because these runners must not be restarted. The substitute is a new session on a freshly started runner. Version and variable changes for the move of auto mode's checks to the server go into the image and environment variables used by the `spawn-runner` hook. Self-hosted environments are a public beta on Team and Enterprise plans; update before February 16, 2027.